**My group report prints `rbac_role_01N2pQrS8tUvWxYz5AbCdEfGh` where I wanted a readable label. How do I turn that into a role name with the Compliance API?**

A group record's `roles` array holds the IDs of the roles assigned to that group, and those IDs match the `id` values returned by List Compliance Roles (`GET /v1/compliance/organizations/{org_uuid}/roles`). Fetch the role list, index it by `id`, and look up each entry from the group's array. The matching role record supplies `name` and `description`:

```json
{
  "id": "rbac_role_01N2pQrS8tUvWxYz5AbCdEfGh",
  "name": "Compliance Reviewer",
  "description": "Read-only access to chat and project content for legal review.",
  "created_at": "2025-06-01T10:00:00Z",
  "updated_at": "2025-06-15T14:30:00Z"
}
```

With that record, your report can show "Compliance Reviewer". Listing groups and listing roles both require `read:compliance_org_data` on the Compliance Access Key.